**How long is the report from S&P Global's earnings preview skill, and how is it laid out?**

The `earnings-preview-single` skill, part of the S&P Global partner plugin in the GitHub repository anthropics/financial-services, produces a self-contained HTML earnings preview that targets 4-5 printed pages. The report has two halves that are meant to be tightly integrated. Pages 1-2 carry the narrative, with the cover and thesis first and then estimates, themes and news. Pages 3-5 carry the figures, meaning all charts and tables. A mandatory appendix of data sources and calculations fills the final page or pages, and the skill says not to skip or abbreviate it.